Halfway through a long dungeon description, a tabletop role-playing companion app drops its connection, and the game master is left with half a cavern. The app runs on Claude Haiku 4.5, and its developer wants the text finished from that point.

For Claude 4.5 models and earlier, an interrupted Messages API stream is recovered in three steps. Save everything received before the error, send a new request whose new assistant message begins with that partial response, and stream the remainder:

```python
messages=[
    {"role": "user", "content": original_prompt},
    {"role": "assistant", "content": partial_text},
]
```

Claude 4.6 and later models differ in the second step: the partial response goes in a user message, along with an instruction to continue. On any model, tool use and thinking blocks cannot be partially recovered, so resumption starts from the most recent text block. Streams with structured outputs or strict tools are discarded and sent again.